**Special characters in plugin settings values**

The plugin-settings parsing guide in the plugin-dev toolkit for Claude Code warns that values with special characters need careful handling. Its examples from a `.claude/plugin-name.local.md` file are a message containing colons, a path containing spaces and a regular expression. Its rule is to always quote shell variables when using them. In the code, `$FRONTMATTER` is the YAML block already extracted from the file.

```bash
MESSAGE=$(echo "$FRONTMATTER" | grep '^message:' | sed 's/message: *//' | sed 's/^"\(.*\)"$/\1/')

echo "Message: $MESSAGE"  # Quoted!
```